"How do we get Claude Managed Agents running on a server of our own?" asks the lead developer of a farm-irrigation scheduling product. She has heard that an agent on such a server can be paused in an emergency, and she has spent an afternoon hunting for a way to turn the offering on.

What she wants is self-hosted Claude Managed Agents, and access to it comes by request. She contacts her company's Anthropic account team and asks for it. One check is worth making first: if she belongs to a Claude Console organization that already has access, she can sign in to the Claude Console at https://platform.claude.com and switch to that organization. If none of her organizations has access, the Anthropic account team is the route.